`next_page` is the pagination cursor in responses from `GET /v1/compliance/apps/sessions/local`, the Claude Compliance API endpoint that lists local sessions. It is prefixed `page_` and is null when no further page exists. Sending its value as the `page` query parameter fetches the following page. Pagination runs forward only, with no reverse cursor. Clients should treat the token as an opaque string and not parse it, since its format may change without notice. Here `$NEXT_PAGE` holds the previous response's cursor:

```bash
curl "https://api.anthropic.com/v1/compliance/apps/sessions/local?page=$NEXT_PAGE" \
    -H 'anthropic-version: 2026-10-21' \
    -H "Authorization: Bearer $ANTHROPIC_COMPLIANCE_API_KEY"
```